**Q: A `science` product value covers what, exactly? And will my older Claude Enterprise usage get relabeled?**

Older usage stays where it was. Anthropic announced on December 18, 2026 that, for Claude Enterprise organizations, some Claude Science plugin use counted under the `science` product instead of `chat`, `cowork`, or `chat_cowork_unified`, and that earlier usage didn't move. The change applied to the Usage and Cost Analytics API and to the usage and cost reports of the Claude Enterprise Analytics API. The `science` value also covers the Claude Science app, so it includes more than plugin use. If your product filter lists any of those three products, add `science` to it.